An integrations developer wants an agent to call a vendor API without ever holding the key. The vendor's docs only show the key appended to the URL, and every request comes back rejected.

In Claude Managed Agents, a vault's environment variable credential gives the sandbox a placeholder that is swapped for the real key at egress. The credential's `injection_location` field controls where, and it has only two flags, `header` and `body`:

```
injection_location: {header: true, body: false}
```

There is no query-string option, so a key in `?api_key=...` is never substituted. APIs that only accept query-parameter auth can't use environment variable credentials.

The road trip planner quickstart in anthropics/claude-quickstarts notes the same limit for the National Park Service API: if its agent falls back to the `?api_key=` form, the request carries the placeholder.